**Q: I'm new to this. I assume that after adding MeisterTask to Claude I have to design every workflow from scratch?**

Not according to MeisterTask. Its Claude marketplace listing says it provides template skills and pre-built workflows for the most common MeisterTask use cases, offered as a fast way to get started. The range it gives runs "from project kickoff to task breakdown," so starting a project and splitting work into tasks are the two named examples. These templates accompany the MeisterTask MCP server, which connects a MeisterTask workspace to an AI assistant and lets the assistant act on it once authorized.